A cinema group holds one account per region with a digital-signage vendor. All of the group's Claude agents arrive with the same issuer, and the vendor's code simply picks the first account it finds.

Workload authorization grants in Claude Managed Agents (beta, by request), which are short-lived JWTs identifying an agent and its organization, handle this with `aud_tenant`. When customers can have several accounts, the operator of the authorization server gives each account an identifier, such as `acme-prod`, for the customer to set as `aud_tenant`.

Once the vendor uses it, three rules apply at the token endpoint. A grant that lacks `aud_tenant` is rejected. The account it names must belong to the customer that the `iss` claim identifies. The access token is issued for that account.